**Why order matters when EFS is added to a linked workspace**

A platform built on Claude can give each customer a linked workspace, which is a workspace tied to that one customer's user profile. Enterprise Frontier Safeguards (EFS) can be added to such a workspace after it exists, with a bucket that the customer holds and, for some customers, a key. The procedure is short, and most of its rules concern what must happen first.

Eligibility comes before everything else. A workspace on Legacy zero data retention (Legacy ZDR) cannot have EFS turned on. The platform serves that customer by creating a new linked workspace and moving the customer's traffic into it.

In any other linked workspace, the work is done through the Admin API, using a credential that is able to attach storage. It has three steps in a fixed sequence:

1. **Check what changes.** The operator reads up on what turning on EFS changes. A workspace that already carries traffic adds a second topic to this reading: when and where Access Transparency turns on.
2. **Attach the bucket.** The customer's bucket is connected to the workspace.
3. **Attach any key.** This step applies only to customers who use a key.

The third step is flexible about timing and strict about traffic. The key may travel in the same request that attaches the bucket, or it may follow in a later request. Until it is attached, however, nothing should be sent through the workspace. A single test request counts as traffic under this rule, so an operator who splits the bucket and the key into two requests has to keep the workspace silent until the key is in place.